A grant writer at a rural health charity has found a dense call for proposals. She also needs more prospects, and last year she fell behind on thanking donors and filing reports.

The funding skills in Anthropic's Claude for Nonprofits plugin cover the work before and after an application. On the front end, they can find funders, give a breakdown of any grant call, and draft proposals from the organization's own material. For follow-through, they help with meeting prep, thank-yous, and reports. In her case that means starting with a breakdown of the call in hand, then drafting from what the charity has already written. The plugin comes installed for every verified nonprofit, and Anthropic says to start by giving Claude the organization's context before using the skills.